**Why Claude Desktop's automatic restart comes later than expected**

A sleeping computer or a closed app adds nothing to the countdown before Claude Desktop restarts itself into a version that IT installed, and every launch of the app resets the count to zero. A task that Claude is working on postpones the restart too, unless the task runs on an SSH host and the app expects to resume it afterward. These rules govern third-party (3P) deployments with automatic updates stopped by `disableAutoUpdates`, and they describe the restart that `installedUpdateEnforcementEnabled` turns on.